**Anthropic PHP SDK 0.54.0**

Version 0.54.0 of the Anthropic PHP SDK was released on 2026-09-30 with one listed feature: support for the API endpoint that lists spend limits. It came out on the same date as version 0.53.0, which had already added spend limits to the SDK's Admin API coverage. The list endpoint itself arrived only with 0.54.0.